**Q: Which Claude models have the newest training data? I want the latest knowledge possible.**

Look at the models with a June 2026 knowledge cutoff, the date up to which their training data extends. June 2026 is the most recent cutoff that the Claude Help Center lists, and five models share it: Claude Fable 5.2, Claude Fable 5.1, Claude Opus 5.5, Claude Sonnet 5.5 and Claude Haiku 5.5. Claude Opus 5 follows just behind, with data up until May 2026. Even these five have a limit: they may not be aware of anything after June 2026, and they may lack accurate information if you ask about events past that month.